Suppose a user asks an AI coding agent to move a TestDino session's state to under review, or to assign a session to alice@example.com. Another user might want a new exploratory session for auth regression, or a list of the exploratory sessions in a project. All four are given as good requests for the same skill, testdino-sessions, which the TestDino plugin provides for working with exploratory testing sessions.